**Escalating from Sonnet 5.6 without losing its reasoning**

A router that escalates a hard conversation away from Claude Sonnet 5.6 has only one other model that can use the existing thinking blocks: Claude Opus 5.6. Sending it to a Claude Fable or Claude Mythos model means the API drops those blocks and the model answers without them. The trip back down is lossy too, since no model other than Opus 5.6 reads what Opus 5.6 wrote. These limits come from preserved thinking.